**Grouping Claude Console usage by actor shows names for some keys and just the key for others. What decides that?**

The kind of API key decides it. In the Usage and Cost Analytics API (beta), `actor` is who a request is attributed to. Personal keys and service account keys act as the user or service account they're linked to, so that identity appears as the `actor`. Workspace keys (legacy) have no linked identity, so the key itself is the `actor`. In both cases `api_key_id` holds the key's ID.

Grouping by both dimensions in the Python SDK shows the difference:

```python
import anthropic

client = anthropic.Anthropic()

rows = client.beta.organization.analytics.usage.list(
    starting_at="2026-09-01T00:00:00Z",
    ending_at="2026-09-08T00:00:00Z",
    group_by=["actor", "api_key_id"],
)

for row in rows:
    print(row.group.actor, row.group.api_key_id)
```